Two kinds of sessions power a 3D-printing shop's quoting agent on Claude Platform on AWS. Some run on an environment that the shop hosts itself, and the rest do not. Both kinds should remember which materials warped on past jobs.

The feature for that is a memory store, which Claude Managed Agents uses to keep information across sessions. Claude Platform on AWS provides memory stores in beta for all models, with one exclusion: a session on a self-hosted environment can't attach one. Changing the model doesn't help, because the limit concerns the environment.

The shop therefore attaches its store only to sessions that aren't on a self-hosted environment. It sends `agent-memory-2026-07-22` on memory store calls and `managed-agents-2026-04-01` on session endpoints, including the attach step. Both headers on one memory store call return a 400 error.